One eval run of a Claude app can be reported at costs several times apart, depending on how it is priced. Cached input bills for less than fresh input, so a flat calculation and a cache-adjusted one pull away from each other fast when much of the input is served from cache. A search for lower cost therefore fixes three things at the start and states them: the price sheet, cache-adjusted or not, and promo versus standard. Together they form the pricing basis.